`MessageNewParams`, the request struct passed to `client.Messages.New` in the Anthropic Go SDK, has its own top-level `CacheControl` field. Setting it places the prompt cache marker automatically on the last cacheable block of the request. It is an alternative to the block-level `CacheControl` field, such as the one on an `anthropic.TextBlockParam` in `System`, where the developer chooses which block carries the marker.